A resumption token is the means of continuing a `pause_turn` response when the Claude API request enables Resumable Messages, which are in beta. `pause_turn` is the stop reason given when the API pauses its server-side tool loop on a long-running turn. If the continuation request has Resumable Messages enabled but carries no token, it can return a 400 error.